# A conversation about a Bedrock desktop agent and Claude Sonnet 5.6

Two engineers discuss an agent that fills in order forms with computer use and records results through strict tool use, which holds tool calls to a schema. It runs on Claude Sonnet 5.5 on Amazon Bedrock.

**Ines:** Our `computer_20251124` tool works today. Does it survive the upgrade?

**Tomas:** It doesn't. Claude Sonnet 5.5 accepts that tool on Bedrock, but Claude Sonnet 5.6 returns a 400 error for it. We move to the `computer_toolset_20260801` toolset, and the agent loop needs updating too.

**Ines:** The strict tool has this property in its schema.

```json
{"type": "string", "nullable": true}
```

**Tomas:** `nullable` isn't part of JSON Schema. For strict tool use and structured outputs, Claude Sonnet 5.6 rejects most keywords like that with a 400 error, even if Claude Sonnet 5.5 accepts them. We remove it or replace it.

**Ines:** With a clean schema, can we run each strict call without checking?

**Tomas:** No, because a rare mismatch is still possible. Claude Sonnet 5.6 can report it with the stop reason `schema_enforcement_failed`, which Claude Sonnet 5.5 doesn't return. Amazon Bedrock returns an error instead, so that is the form our deployment must handle. Code that gets the stop reason has to check it before parsing JSON or running the call.

**Ines:** Both fixes alter our tool definitions. Can we apply them to sessions in progress?

**Tomas:** They belong in new conversations. The API checks that the system prompt, tools, and messages before a returned thinking block haven't changed, and on Claude Sonnet 5.6 a Messages API request that fails gets a "bound to a different conversation" 400 error by default. Dropping an empty thinking block can fail that check, and so can a change in an MCP server's tool list.